**Relying on one block type for mid-loop reasoning**

Code that separates reasoning from user-facing output is simpler when reasoning between tool calls has a fixed home. In the Claude API, that reasoning always arrives in thinking blocks on a specific set of models. The Sonnet members are Claude Sonnet 5.5 and Claude Sonnet 5.6. From Opus come Claude Opus 4.7, 4.8, 5, 5.5 and 5.6. Mythos contributes Claude Mythos Preview and Claude Mythos 5, 5.1 and 5.2, and the set is completed by Claude Fable 5, 5.1 and 5.2.